An engineering manager at a logistics company leads eight developers, and each of them briefs their AI coding tool in private. She wants the planning to happen together, across the whole team, before any of it reaches the tool, and she is looking for a conference talk on that subject.

One session at Code w/ Claude 2026 matches her question. Its title is "Measure twice, cut once: Closing the gap between AI intent and execution". According to its listing on claude.com, the session covers two things: agent orchestration, and team-wide collaborative planning that feeds into Claude Code. The second topic is the one she came for, since it treats planning as shared team work whose result becomes input to Claude Code.

She can find the listing at https://claude.com/code-with-claude/session/sf-ext-measure-twice-cut-once-closing-the-gap-between-ai-intent-and-execution.